`workflows.max_agents_per_run` (environment variable `CMA_WORKFLOWS__MAX_AGENTS_PER_RUN`) limits the total number of agents that a single dynamic workflow run can start on a self-hosted Claude Managed Agents server. The default is `1000`. A run that requests more agents than the limit ends in an error. The lowest accepted value is `1`, and the highest depends on the server's `store.backend` setting: `10000` when it is `postgres`, and `2000` when it is `memory`.